Should there be two agents? A developer on a film festival's submissions platform thinks so. Her current agent coordinates a roster, a set of other agents that check runtimes and write synopses. Once a year, hundreds of entries need a staged sweep, and she assumes that mode would force her to remove the roster or build a duplicate agent.

Neither is needed. In Claude Managed Agents, dynamic workflows, where the agent runs many agents in phases as a background workflow run, can be combined with a roster. One `multiagent` object carries both:

```
multiagent: {type: "multiagent_20261001", subagents: {...}, workflows: {type: "enabled"}}
```

She updates the existing agent with `POST /v1/agents/{id}`, leaving the roster in place and adding `workflows`, plus a system-prompt line saying when to start a run. The update creates a new version, and sessions already running stay on the version they pinned.